# Prompt review: two verification requests, revised

A teammate drafted two prompts for checking Claude's work. Both are compared here with examples from Claude Academy's discernment toolkit.

## Prompt 1, in Claude Code

```text
Look over the rate limiter you just wrote and tell me if it's good.
```

**Comment:** This asks the agent that built the code to judge it. Request a subagent instead, meaning a fresh agent that had no hand in constructing the output. Such a reviewer is more likely to catch errors or dangerous assumptions, which is the point of Claude Code's built-in adversarial review. The draft also names no standard to check against. Suggested replacement:

```text
Use a subagent to review the rate limiter diff against PLAN.md. Check that every requirement is implemented, the listed edge cases have tests, and nothing outside the task's scope changed. Report gaps, not style preferences.
```

## Prompt 2, after Claude has written a research summary

```text
Is everything in this summary accurate?
```

**Comment:** A yes or no from Claude leaves you with nothing external to verify against. Source grounding does better here: Claude cites where each claim came from, and you can quickly sort what holds up from what requires additional research. Suggested replacement:

```text
For each factual claim in your answer, tell me where it came from. Quote the exact passage from the source and include the link or page number. If a claim comes from your general knowledge, label it "unsourced" so I know what to check first.
```

This version asks for an exact quotation and a link or page number for each claim. The "unsourced" label marks the claims drawn from general knowledge, and those are the ones to check first.